**Strings and symbols were interchangeable for `type:` in Anthropic's Ruby SDK as far as Sorbet cared. Has that stopped being true?**

For required one-value `type` fields in v2 (Claude API version `2026-10-21`), yes. These are nearly all on Managed Agents classes under `Anthropic::Beta`. The old flexibility came from the `Type::OrSymbol` alias, which allowed a `String` as well. That alias went away with the enum modules, as did `Type::TaggedSymbol`, and the field's type is now `Symbol`. As a result, `.new(type: "text")` fails type-checking. Pass `:text`, or leave the keyword out, since it has a default:

```ruby
Anthropic::Beta::Sessions::BetaManagedAgentsTextBlock.new(text: "Hello Claude!")
```

RBS users see a parallel change: each class's `type_` alias is removed, and the field is typed as the literal, such as `:text`.